Forwarding a scanner's raw result code is the easy way to explain a block, but the person on the other end cannot decode it. In Inference hooks, available only to Claude Enterprise organizations, the explanation from your AI security server (the service that allows or denies governed requests) is shown to the end user. Translate the finding into something that user can act on, for example the kind of content to remove. Put that plain instruction, within the 500-character truncation limit, in `deny_reason`.